The `## Business context` profile written by the `smb-onboard` skill in Anthropic's Small Business plugin sets formats for several fields. Country is an ISO 3166 two-letter code such as GB, AU, NZ, US or CA. Currency is the ISO 4217 code the business invoices in, such as GBP, AUD or USD. Financial year end is a day and month, for example 30 June. Connected tools are listed by product name, "Trello", never by a registration name like "small-business:trello".